A freelance event planner wants sixty outside vendors to review a venue schedule she built as an artifact in Claude. Two weeks ago she emailed invitations to some of them, and she wonders how long those stay valid.

Inviting people to an artifact by email is in beta on Pro, Max, Ultra, Team, and Enterprise plans. A pending invitation expires after 30 days, while an accepted one doesn't expire. The artifact's "Share" menu shows when each pending invitation runs out.

Her list of sixty won't fit. One artifact can have up to 50 people invited from outside the organization, and pending and accepted invitations both count toward the 50, so vendors who haven't answered still take up places. She should also tell her vendors abroad to expect English, because invitation emails are in English.